**What a Preview routing result contains**

The Preview routing result in Claude for Government lists the tenant's routing rules in order and gives the outcome of each one for the email address that a tenant administrator entered. It covers sign-in rules, which run each time a person signs in. When SCIM is connected, it also covers directory provisioning, whose rules run when the agency's directory creates or updates someone through SCIM. Without a SCIM connection, the result covers sign-in only.